A request built by a caller of the Anthropic SDK for Rust is not supposed to be altered by SDK code: validating, reordering, defaulting or dropping any part of it draws a review finding. Repeating on the client a validation that the API already performs draws one too, as does breaking on a field, union variant or enum member unknown to the current SDK version. Reviewers report all of these as "Important", following REVIEW.md in the anthropic-sdk-rust repository.